An observatory's scheduling tool, written in Java, sends its Claude API requests through `HttpRequest.Builder` rather than the Anthropic SDK. The tool has OpenTelemetry spans of its own, and the maintainer wants the API's spans joined to them without rewriting the HTTP layer.

Without the SDK, whether on raw HTTP or another client, the application passes the trace context along itself. It injects the active span's context into the request headers with the W3C trace context propagator:

```java
W3CTraceContextPropagator.getInstance()
    .inject(Context.current(), requestBuilder, HttpRequest.Builder::header);
```

`Context.current()` supplies the active context, so the line runs while the tool's span is current. `requestBuilder` is the request under construction, and `HttpRequest.Builder::header` is the setter used to write the headers. That injection connects the Claude API spans to the observatory's own traces.